# Hypothetical incident review: the wrong organization paid

**Setting.** A product uses Linked billing, a Claude Platform beta on the Claude API that charges requests to a customer's own Claude organization. Each linked organization has a user profile, and the profile holds the connection created when that customer approved the app.

**What happened.** A background worker kept a profile ID from the previous job in a variable. Jobs for Customer A went out naming Customer B's profile. Both customers were linked, every request succeeded, and Anthropic billed Customer B's organization.

**Why nothing alerted.** All requests are sent as the product's operator service account, and the customer is named in the `anthropic-user-profile-id` header. When that header names another linked customer's profile, Anthropic bills that customer and returns no error. The header also decides whose usage a request counts in, whoever pays, so the traffic counted under Customer B's profile too.

The team's monitoring watched `error.details.error_code`, where `/v1/messages` reports refusals. With `bill_to` set to `"user_profile"`, the Claude API has two outcomes, billing the named customer or refusing the request, and it never charges the operator instead. These requests took the first outcome.

**Fix.** The worker now reads the ID from the job's own customer record and checks it on each request. In the Python SDK, `user_profile_id` fills in the header. Customer billing also needs `billing_policy` in the body and the beta header:

```python
client = anthropic.Anthropic()

message = client.beta.messages.create(
    model="claude-opus-5-6",
    max_tokens=1024,
    messages=[{"role": "user", "content": "Hello, Claude"}],
    betas=["user-profiles-billing-2026-10-01"],
    user_profile_id="uprof_01HV9Z",  # from this job's customer record
    billing_policy={"type": "billing_policy", "bill_to": "user_profile"},
)
```

**Verifying the fix.** The team replayed the jobs against a test customer, a second organization of its own. It budgeted for the run, since a test customer pays real money like any other.